**Q: If someone obtains the authorization code from an MCP connector sign-in in Claude's Office add-ins, can they trade it for an access token?**

A: Not with the code alone. MCP connector authorization in the add-ins uses PKCE (Proof Key for Code Exchange), so redeeming the code also requires a verifier. The add-in generates this random verifier locally, sends only its SHA-256 hash to the identity provider when sign-in starts, and keeps the verifier itself in browser session storage.

The token endpoint rejects any exchange that does not present the original verifier. The redirect to `pivot.claude.ai/auth/gateway-callback` carries only the one-time `code` and the `state` value, so the callback page has no way to obtain a token. Only the add-in running on the user's machine holds the verifier.